**`order_by=updated_at`: step two of an export**

`order_by=updated_at` switches the Claude Compliance API's remote session list (Claude Enterprise) from newest-created-first to activity order, least recently active first. Combined with `updated_at.gte` or `updated_at.gt`, it returns sessions active since that time, with unchanged fields. Use it after one full default-order listing. The first page's bound must fall inside the last 30 days; past that, list in default order once more, then resume.

```bash
curl --fail-with-body -sS -G \
  "https://api.anthropic.com/v1/compliance/apps/sessions/remote" \
  -H "x-api-key: $ANTHROPIC_COMPLIANCE_ACCESS_KEY" \
  -H "anthropic-version: 2026-10-21" \
  --data-urlencode "order_by=updated_at" \
  --data-urlencode "updated_at.gte=2026-12-03T08:00:00Z" \
  --data-urlencode "limit=500"
```